Put a skill's most critical instructions at the beginning of its `SKILL.md` file, because the beginning may be all that survives later in a Claude Code session. If Claude has stopped following a skill and the later parts seem to be missing, calling the skill once more restores everything it contains. The event behind this loss is compaction, after which Claude Code can retain just the opening portion of an invoked skill.